**Missing test files while browsing changes in Claude Code**

If you are looking through uncommitted changes in a panel next to a Claude Code conversation and see no test files or generated files, they are hidden, and clicking the line that shows their count reveals them. In that panel you reach any file with a click. When the same viewer appears above the prompt instead, it is driven from the keyboard: up and down arrows to step through files, Enter to open one. Both layouts belong to the `/diff` command.